A product manager works on software that a city uses to process applications. Reviewers compare each submission with local rules by hand, and she wants to speed that up while keeping a record of what was done and a human in charge of the outcome.

Anthropic presents building on Claude as a way to ship agentic features, meaning features that carry out steps of a task, into products that government organizations already use. In its description, such a feature checks applications against local code, drafts decisions, and logs every step for audit.

The decisions remain drafts until someone has looked at them. In the use case Anthropic describes, a person reviews the work before anything goes to the applicant.